**Proof of skills learned outside school**

A woman who left school early learned bookkeeping by running her family's shop. She has the skill but no certificate, and she asks a community worker whether any organization is working on recognizing that kind of learning.

Pratham, an education nonprofit founded in India, set a related three-year goal, according to Anthropic's customer story on the organization. It aimed to evolve its Anytime Testing Machine (ATM) into a learning and credentialing engine that recognizes competencies gained through non-linear pathways, available to learners worldwide.

The ATM, as the story describes it, is a practice assessment system: students write answers by hand and photograph them, the images are converted to text, and Claude evaluates the responses and gives feedback that teachers can review and refine. The credentialing role is a goal for the next stage, and the community worker should describe it to her that way.